Pilot post-mortems, the reviews held once a pilot concludes, are the closing topic of Step 2 in Anthropic's Enterprise AI Transformation Guide for Life Sciences. The guide advises looking past headline numbers to moments of unexpected value, friction in practice and workarounds that teams invented, and it says these anecdotes are often more informative than the metrics. On the technical side, it recommends probing system reliability, integration snags, data-quality surprises and infrastructure needs that appeared only under real conditions. It also asks why some teams embraced the tool while others quietly resisted.